The tokenizer introduced with Claude Opus 4.7, which is the current one, packs fewer words into a given number of tokens than earlier Claude models did. On it, 1M tokens corresponds to roughly 555k words, or about 2.5M Unicode characters. Models that came before Claude Opus 4.7 fit about 750k words into the same 1M tokens. All of these figures are approximations.